The owner of a small job shop likes short reports. She asks whether every problem found in a customer's request could go into a single list, so her estimator has only one thing to read.

The `customer-inquiry-intake` skill in Anthropic's Claude for Manufacturing plugin warns against that merge. It separates missing fields, which nobody stated, from ambiguous fields, where two sources disagree. A missing field needs a question to the customer, and an ambiguous one needs a decision, usually by the estimator. In one combined list, the estimator has to re-sort the entries before doing anything, working out which ones to ask about and which to decide. That sorting is the work the intake was meant to remove, so the skill keeps a missing register and an ambiguous register apart.